Since a policy file landed in his infrastructure repository, Stefan has noticed that some pull requests no longer get Claude's automatic feedback. He assumes an outage.

The **Claude Code Review** check, which reports the state of Code Review in Claude Code, shows the real cause when its title is **Code review not run: no policy rule uses it**. The repository has a Claude Approvals policy file, and that policy asks for no review on this pull request, so the automatic review didn't run. For a single pull request, Stefan can comment `@claude review` to get a review anyway. To bring automatic reviews back, Code Review has to be named in a policy rule that meets two conditions: the rule has a `verdict`, and it matches the changed files.